**Static routing and tenant headers for web search**

When the search server behind Claude Desktop on 3P's web search connector needs a fixed routing or tenant header, that header can be written directly into the configuration as a name → value pair. The app sends such values to the server's own origin and nowhere else. The place for them is the `headers` object of the `managedMcpServers` entry whose `server` is `websearch`. An API key or any other credential must stay out of that object and be supplied by the `headersHelper` script.